**A response that starts and then freezes**

Sofia maintains a code-review bot on the TypeScript Agent SDK. Occasionally a reply begins, emits some text and then goes silent mid-sentence. She plans to add her own detection for this.

Claude Code has it built in. The stream watchdog aborts an API request when the headers have arrived but the response body stops streaming. It is on by default for all providers, so Sofia has nothing to enable. After the abort, Claude Code's automatic retry behavior depends on how far the response had progressed.

Two environment variables control it. `CLAUDE_STREAM_IDLE_TIMEOUT_MS` sets the idle time, with a default and minimum of `300000`. `CLAUDE_ENABLE_STREAM_WATCHDOG` switches it, and `0` disables it through the `env` option of `query()`:

```typescript
options: {
  env: { ...process.env, CLAUDE_ENABLE_STREAM_WATCHDOG: "0" },
}
```

`API_TIMEOUT_MS` does not cover this case, because it limits only the wait for headers.